**Installation settings: one for the organization, one per group**

Installation settings attach to an organization-owned Claude Enterprise plugin at two levels: a single organization-wide setting, and one setting for each role-based access control group. Group level wins where it exists. A member of any group holding a setting receives the most permissive of those groups' values, ranked `required`, `auto_install`, `available`, `not_available`, in place of the organization-wide value. All other members receive the organization-wide value. When a group is deleted, its settings disappear from every plugin.